A university's data team is backfilling months of activity from the Compliance API on Claude Platform. Their pager skips ahead whenever a page fails, and after a burst of 429 responses they notice gaps in the results.

A 429 Too Many Requests is retryable, with two rules. First, wait for as many seconds as `retry-after` specifies. Second, leave the cursor, the marker of the current position in the paged results, where it is, so that the retry asks for the same page.

```python
import time

def fetch_with_wait(fetch_page, cursor):
    while True:
        response = fetch_page(cursor)
        if response.status_code != 429:
            return response
        time.sleep(float(response.headers["retry-after"]))
```

In this Python sketch, `fetch_page` is the team's own HTTP function. The loop passes an unchanged `cursor` on every attempt and takes its delay from the server's value.